Amazon Bedrock (bedrock-runtime), Claude Models on Google Cloud (Google managed) and Microsoft Foundry have one thing in common for Claude vision, the image input feature: their availability covers a single API. Each lists the Messages API as Available for all Claude models, and none has a vision entry for Claude Managed Agents. The first two also accept base64 image sources only, whereas the Microsoft Foundry entry has no note on source type.